**Can I count on a role from Get Compliance Role always having its timestamps filled in? I was going to parse them as Unix seconds.**

No on both counts. The Claude API's Get Compliance Role endpoint (`GET /v1/compliance/organizations/{org_uuid}/roles/{role_id}`) returns two timestamps: `created_at`, when the role was created, and `updated_at`, when it was last updated. Each is typed as string or null, so check both for null before parsing. When a value is present, it is an RFC 3339 date-time string and not a number:

```json
"created_at": "2025-03-12T18:22:41.123456Z",
"updated_at": "2025-03-14T09:05:17.456789Z"
```

Use an RFC 3339 parser that handles fractional seconds, as these sample values have six digits after the decimal point.